Export CSV, the Claude Enterprise Analytics API, and the Compliance API's List projects are the three sources of claude.ai project IDs for the project tag endpoints (beta). Export CSV is found on the spend by project or tag page in claude.ai. Each of the three serves the same two needs: getting the ID of a classic project, and getting many project IDs at once.